**Fees for server-side fallback**

Pricing for server-side fallback has no line item for the feature itself. Server-side fallback is the beta capability (header `server-side-fallback-2026-07-01`) on the Claude API and Claude Models on Google Cloud (Anthropic managed) that retries a refused request on another model and returns one response. Every try by a model is called an attempt. Each billable attempt is charged at the prices of whichever model ran it, and the request costs the total of those charges. Two billable attempts on two different models therefore involve two sets of model prices.